A newly created Zoom user should be active before a meeting is scheduled for them, and there are three ways to reach that point. Code can repeatedly call `GET /users/{userId}` and continue once status equals `"active"`, it can wait for Zoom's `user.activated` webhook to arrive, or it can use the `autoCreate` creation action so that the user is activated automatically. All three approaches are laid out by the Zoom plugin in the anthropics/knowledge-work-plugins repository, in its guide "User and Meeting Creation Chain".